**Q: I'm new to Cowork. When Claude hands me a Markdown file, do I only get raw text to look at? And can I see how long the document is?**

You get more than raw text. Claude Desktop v1.21459.0 (2026-07-14) changed Cowork so that Markdown files Claude delivers open in the document editor instead of a plain-text preview, without flashing the old viewer first. For length, look at the document bar above the composer, the box where you type messages. The same release gave each document bar a live word count and a copy button, so you can check a draft's length and copy it from there.